**Two teammates, two Bedrock strings, both correct**

At a ski-rental company, two engineers disagree in code review about how the gear-sizing assistant should name Claude Sonnet 5. One wrote a string beginning with `anthropic.`, the other one beginning with `global.`, and each assumes the other made a typo.

Neither did. Claude Sonnet 5 has two Bedrock model IDs, one for each platform:

| Platform | Model ID |
| :-- | :-- |
| Amazon Bedrock | `anthropic.claude-sonnet-5` |
| Amazon Bedrock (bedrock-runtime) | `global.anthropic.claude-sonnet-5` |

The bedrock-runtime ID is the Amazon Bedrock ID with `global.` placed in front. To settle the review, the team checks which of the two platforms the service calls and keeps the matching string. Both differ from the bare `claude-sonnet-5`, which is the ID on the Claude API and on Claude Platform on AWS.